Legal, academic, business, or government documents must be edited through the "Redlining workflow," a tracked-changes process that is also the recommended default when a Word file belongs to someone else. Simple changes to one's own document call for "Basic OOXML editing" instead. Building a new file follows "Creating a new Word document," and reading or analysis relies on text extraction or raw XML access. These routes make up the workflow decision tree that the docx skill gives Claude, as reproduced in Anthropic's guide "How to create Skills."